**A status page that answers the whole network**

While listing open ports on a build server, Aisha notices that her laptop can fetch status and metrics pages from it with no login. The server runs the orchestrator for Claude Code self-hosted environments (public beta on Team and Enterprise plans), the process that starts runners on demand. Its `/healthz` and `/metrics` endpoints need no credentials, and by default they are served on every network interface.

Only a local script reads them, so Aisha binds them to loopback with `--health-host 127.0.0.1`:

```bash
claude self-hosted-runner orchestrator \
  --environment-secret-file /etc/claude/environment-secret \
  --hooks-dir /etc/claude/hooks \
  --health-host 127.0.0.1
```

The flag adds no authentication. Any process sharing the orchestrator's loopback interface, such as another container in the same pod, can still read both endpoints. Clients that reach the health port over the network stop working, so each one should be checked beforehand.